After an apply stops midway, or a create ends in a server error or a dropped connection, the first question is whether the object was made anyway. Look for it before applying again. When it turns up, Terraform state still lacks it, and the next apply with the Anthropic Terraform provider (`anthropics/anthropic`) can either make a second copy or fail. Importing the object into state closes that gap. You add an `import` block, review the result with `terraform plan`, and finish with `terraform apply`.